An application that calls Claude through the Converse API on Amazon Bedrock (`bedrock-runtime`) cannot use resumption tokens to continue stopped turns there. To get that ability, outside AWS GovCloud where it isn't offered, the calls need to go through the InvokeModel API instead. Streaming is optional, since either mode is accepted. InvokeModel is the only `bedrock-runtime` route to the Resumable Messages beta.